**Q: If I want my whole team to have a Claude Code slash command, it goes in the project's `.claude/commands/` folder, right?**

Correct. The command-development skill in the plugin-dev toolkit (anthropics/claude-plugins-official) lists three locations for Claude Code slash commands, and `.claude/commands/` is the project location, which is shared with the team. Personal commands, the ones that are your own, belong in `~/.claude/commands/`; that path differs from the project one only by its `~/` prefix. The third location is for plugins: commands specific to a plugin live in `plugin-name/commands/`, where `plugin-name` stands for the plugin's directory.